An IT engineer at an architecture firm is adding the firm's own encryption key on claude.ai. After she clicks **Add**, a short message comes back with no further detail:

```text
The encryption key couldn’t be added.
```

She is setting up customer-managed encryption keys (CMEK), and this message means the check on her key failed. **Add** on claude.ai runs the same check as **Verify** in the Claude Console, so the cause lies among the verification failure causes for her key service.

On AWS KMS, those include a wrong organization ID or access granted through IAM instead of the key policy. Google Cloud KMS causes include a wrong organization label or a disabled key version. For Azure Key Vault, examples are a wrong organization tag or a role assignment not yet in effect.